**Claude apps gateway: what developers need to connect**

Claude apps gateway is a self-hosted service between developers' Claude Code clients and an organization's model provider. Developers connect to it from their own laptops with one browser sign-in, using their corporate work account. They don't need a claude.ai account, an API key, or a subscription, because model requests go through the gateway using the organization's upstream credential. Each laptop must run Claude Code v2.1.195 or later.